**Q: Claude stopped partway through a quote and told me to restart Fusion. What tripped it?**

Most likely one of the two integrity checks on path C2 (building from a drawing) in Claude for Manufacturing's `rfq-to-quote` skill. They guard against foreign geometry, meaning bodies or sketches that the step did not create.

Before building, Claude lists bodies and sketches read-only. A fresh document should list none. Anything there means the add-in is replaying an earlier script, so Claude stops and asks you to restart Fusion.

After building, every new body and sketch must be one that the step created, by name. Anything else fails the step for that line. Both lists are recorded, and you are told to restart Fusion.